Before writing any application code, a freelance consultant named Noor wants to try getting an Anthropic-assigned hostname for a client's MCP (Model Context Protocol) servers straight from her terminal. Her API key is already in the `ANTHROPIC_API_KEY` environment variable.

One curl command to the Claude API's Create Tunnel endpoint does it:

```bash
curl https://api.anthropic.com/v1/tunnels \
    -H 'Content-Type: application/json' \
    -H 'anthropic-version: 2026-10-21' \
    -H 'anthropic-beta: mcp-tunnels-2026-06-22' \
    -H "Authorization: Bearer $ANTHROPIC_API_KEY" \
    -d '{"display_name": "Internal MCP servers"}'
```

On success the response has status 200 and contains the tunnel object, including `id` and `domain`. The `anthropic-beta` header is required because the Tunnels API is in research preview, and the API may change without a deprecation period. Noor should run the command once, since creation is not idempotent and each run allocates a fresh hostname. The tunnel rejects MCP traffic until at least one CA (certificate authority) certificate is added.